`requests.get(url)` begins the data preparation in Anthropic's Python legal summarization example by downloading the PDF, after spaces in the URL are swapped for `%20`. `BytesIO` holds the file in memory. `get_llm_text()` extracts the text with `pypdf.PdfReader` and cleans it with regular expressions.

```python
from io import BytesIO
import re

import pypdf
import requests


def get_llm_text(pdf_file):
    reader = pypdf.PdfReader(pdf_file)
    text = "\n".join([page.extract_text() for page in reader.pages])
    text = re.sub(r"\n\s*\d+\s*\n", "\n", text)  # page numbers
    text = re.sub(r"\s+", " ", text)  # extra whitespace
    return text


url = url.replace(" ", "%20")
response = requests.get(url)
document_text = get_llm_text(BytesIO(response.content))
```